**Reading the value (8, 384)**

Eight rows and 384 columns result when the Claude Cookbook's "Tool search with embeddings" recipe embeds its demo tools in Python. The 8 is the number of tool definitions in the library, one row apiece. The 384 is the number of dimensions in every vector that the all-MiniLM-L6-v2 embedding model generates. This line reports it:

```python
print(f"✓ Created embeddings with shape: {tool_embeddings.shape}")
```

Its output is `✓ Created embeddings with shape: (8, 384)`, the shape of the NumPy array named `tool_embeddings`.